**Stopping a tool call before it takes effect in Claude Code**

Anyone who wants to keep a command from executing, a file from being written or a request from being sent needs a hook that acts before the tool runs. In Claude Code that hook is `PreToolUse`, which can prevent or modify the call. A `PostToolUse` hook arrives too late for this, as those actions are complete by the time it starts. The unmodified output may also have been captured already in OpenTelemetry tool spans.